Reviewing a proposed security fix and applying it are the user's own tasks when a vulnerability scan in Claude Code produces a draft. The draft arrives as a patch file for the user to read and then apply. The tool able to write these patch files is the Claude Security plugin, which Anthropic announced in beta on Jul 22, 2026.